In the Claude API, the web fetch tool retrieves what is published at a specific URL and reads it, which adds live web content to Claude's context. It is a server tool, so the API performs the fetch and the developer's code does not. The basic version is `web_fetch_20250910`. A request can limit which sites are reachable with either `allowed_domains` or `blocked_domains`, though not both together. Web fetch matches those entries on the domain only, so an entry that includes a path never matches a web fetch URL.